**Questions and answers on scverse-style cell filtering**

**Where do these recommendations come from?**
They are set out in `scverse_qc_guidelines.md`, a reference document of the single-cell-rna-qc skill. The skill belongs to the bio-research plugin in Anthropic's knowledge-work-plugins GitHub repository, and the document covers quality control best practices for single-cell RNA-seq data according to scverse ecosystem recommendations.

**How is an outlier defined?**
By its distance from the median, measured in Median Absolute Deviations (MADs). For a metric X and a chosen multiplier n_MADs:

```
MAD = median(|X - median(X)|)
Outlier bounds = median ± n_MADs × MAD
```

**Why do the default thresholds keep so many cells?**
The guidelines intend this and give four reasons. Rare but viable cell types may be lost to stringent filtering. Extreme values occur naturally in some healthy cells. A later round of filtering is easier than recovering cells already removed. Moderate variation in quality is handled by modern normalization methods.

**My count depth histogram has a long tail. Is that a problem?**
Long tails are common for count depth, the total UMIs or reads per cell, and MAD filtering deals with them.

**Which histogram shapes deserve a closer look?**
A bimodal distribution may indicate a mix of cell types or quality issues. A sharp cutoff may indicate that the data were filtered earlier or that a technical artifact is present.

**What does a violin plot add?**
It shows distribution shape and density. The median (line) and mean (diamond) should sit close together for a symmetric distribution, and a wide distribution suggests high heterogeneity.